A property manager's bot posts vacancies by navigating listing websites with mouse and keyboard. With Claude Fable 5.2 it works on Amazon Bedrock, yet the identical tool setup is rejected on the first-party Claude API.

The mismatch comes from the computer use tool version. Claude Fable 5.2 and Claude Mythos 5.2 reject `computer_20251124` everywhere except Bedrock and reject `computer_20250124` everywhere. They take `computer_toolset_20260801` wherever computer use is offered, so switching to that toolset makes the bot work on both platforms.

Falling back to a 5.5 model would not avoid the change. Claude Opus 5.5 and Claude Sonnet 5.5 accept only `computer_toolset_20260801` on the Claude API and Google Cloud, while still accepting `computer_20251124` on Bedrock. Claude Sonnet 5.5 also rejects `computer_20250124` on every platform. The toolset is generally available and needs no beta header.